A hospital IT trainer in São Paulo wanted to hear from the people who build Claude, but a trip to Japan was out of the question, and the event he had read about is now over. He asks whether anything from it can still be watched.

The event was Code w/ Claude 2026 Tokyo, and recordings from it are available to replay. Three kinds of content were recorded there: keynotes, demos, and conversations with the teams behind Claude. Those conversations are the closest match for what the trainer was after. Because the material is recorded, he can watch at an hour that suits him in Brazil, and the original agenda times, which were all in Japan Standard Time (JST), no longer constrain him.